**Is there anything in the Claude marketplace for Blender?**

Yes. Blender is listed as a plugin in the Claude marketplace on claude.com, at claude.com/marketplace/plugins/blender. The listing sums the plugin up in one line, calling it a "natural language interface with the Python API and documentation." The Python API meant there is Blender's own, so the plugin is presented as a way to reach that API and the documentation through ordinary language. The listing also calls the offering Blender MCP and carries an "Add to Claude" link. One condition applies before it can be used: its MCP Server requires an add-on.